# Custom pages beside `report.html` in the Claude API hillclimb workflow

The eval tooling in the `claude-api` skill includes a hillclimb workflow, in which variants of an application are graded on a set of cases round after round. The run's files live in a flow directory such as `.claude/hillclimb/<flow>/`, and a report builder turns them into `report.html`. That report remains the deliverable. An additional page is written only where a guide calls for one or the user asks for something the report lacks, such as a chart or a dashboard. The conventions below are defaults, to be adapted to the user's data and wishes.

An additional page is a single static, self-contained `.html` file. It gets a name of its own and is never called `report.html`. It sits in the flow directory, and the script that generates it sits next to it.

The file is regenerated in place whenever a step or round finishes, so the directory does not collect one page per step. A round still in progress carries the label `N/M cases`, and long content starts collapsed.

The top of the page identifies it. It lists the flow, the cases x reps (reps are repeated attempts at each case), the grader and the model, as far as these exist at that point. It also gives the build time and one plain sentence describing what the page shows. Where a score appears, the page says what is measured and whether higher or lower is better.

Self-contained also means offline. No script, font or image comes from a CDN or anywhere else on the network. The page therefore opens directly from `file://`, and the eval data stays on the machine.